Lena, a data engineer, has written a small program that exposes a few helper actions to Claude, and it starts fine from her terminal. What she lacks is a way to tell Claude Code that the program exists.

Her program is an MCP server, meaning it speaks the Model Context Protocol that Claude Code's built-in client understands. The command for registering it is `claude mcp add`, and it takes two arguments. The first is the server name, which can be anything she likes. The second is the command that starts the server. An example looks like this:

```bash
claude mcp add documents uv run main.py
```

Here `documents` is the chosen name and `uv run main.py` is the start command. Lena substitutes her own label and whichever command launches her server.